# Worked Example: A Join Failure in an iOS Meeting SDK App

Suppose a developer has adapted a sample project to embed Zoom meetings in an iOS app with the Zoom Meeting SDK, and the app fails whenever it tries to join. The developer uses the partner-built Zoom plugin from Anthropic's knowledge-work-plugins GitHub repository, a Claude plugin that helps plan, build and debug Zoom integrations.

**Where to look first.** Within the plugin's `meeting-sdk` skill, the file `references/ios.md` ("Meeting SDK (iOS) Pointers") serves as the quick first stop for iOS questions, ahead of the deeper iOS references. Its "Start here" entry points to `../ios/SKILL.md`, the iOS skill file, so that is opened next.

**What to record.** For join failures, the pointers page asks for three items, and the developer works through them in turn:

| Item to capture | What the developer notes |
|---|---|
| SDK version | Which version of the Meeting SDK the app uses |
| init/join return codes | The code returned by initialization and the code returned by the join attempt |
| Meeting number vs meeting UUID confusion | Whether one identifier was used where the other was meant |

**What not to assume.** Because the code came from a sample, it is tempting to treat the sample as a faithful picture of the SDK. The pointers page directs the developer to `../ios/references/ios-reference-map.md` instead, to verify the current iOS API surface before taking for granted that a wrapper or a sample has parity with it. The developer therefore compares the calls borrowed from the sample against the reference map.